**Fallback model chain absent: cases where the request fails**

A fallback model chain names the models Claude Code moves to when Google Cloud's Agent Platform (formerly Vertex AI) rejects the session's model as unavailable. With no chain, the request fails rather than switching in cases such as these:

- The session uses a pinned model.
- It remains on the specific Sonnet or Opus version it started on, such as with `--model`.
- `/model` was last set in this session to a specific non-default Sonnet or Opus version, such as Opus 4.8.
- No model that Claude Code tries is available.

In auto mode, only models that auto mode supports on Agent Platform are candidates.